**Choosing labels that every colleague can read**

When you decide how to label claude.ai projects for cost reporting, assume that each person in your Claude Enterprise organization will be able to read the labels. Leave sensitive information out of the category name and out of the code itself. The labels in question are project tags (their Admin API is in beta): the category is the tag key, for example `team`, and the code is the value, for example `research`.